From the moment a self-hosted Claude Managed Agents worker (beta) claims a session until it finishes with that session or is gracefully stopped, every attached memory store has its own directory in the sandbox. After that the worker deletes the directories, but the store keeps its memories because only local copies are removed. The directories follow the pattern `/mnt/memory/<store>/`. The API reports each exact location, such as `/mnt/memory/user-preferences/`, on the session's memory store resource, in a field named `mount_path`, or `mountPath` in Java and PHP and `MountPath` in C# and Go.